**I'm new to the Zoom Accounts API. How would I ask Zoom to export some data, or delete it, and then see what requests have been made?**

One path handles both jobs. Send `POST /data_requests/requests` to create a data request, which can be an export or a deletion; its operation ID is `CreateDataAccessRequest`. To look back at past requests, send `GET /data_requests/requests`, which lists data request history under the operation ID `GetDataRequestsHistory`.

```
POST https://api.zoom.us/v2/data_requests/requests
GET  https://api.zoom.us/v2/data_requests/requests
```

Both belong to the Data Requests tag in the Accounts reference of the Zoom plugin's rest-api skill, in Anthropic's knowledge-work-plugins repository. That reference notes that scopes are defined per operation, so check the Zoom API Hub operation page for the exact scopes before implementing either call.